Toggle Vim mode in Claude Code, switch the permission mode, or let `/compact` finish, and the custom bar at the bottom is recomputed. The same happens when an assistant message comes in, when the configured `command` under `statusLine` is changed, and when an optional `refreshInterval` timer, which re-runs the command every N seconds, runs out. These events are among the update triggers of the status line, each of which makes Claude Code run your script again.